The three-tier framework in Anthropic's guide "Zero Trust for AI Agents" is meant to accommodate different organizational needs. Its starting level is called the Foundation tier. Organizations begin there and progress systematically as their agent deployments scale and their risk increases. The guide describes the tiers as a roadmap and denies that they are a finish line, on the grounds that threats evolve and controls must advance with them.